A warehouse-inventory agent sends thirty tool definitions and a long set of system instructions with every Claude API call. At shift change it gets throttled on input tokens, and the team has started stripping tools out of requests to squeeze under the limit.

Prompt caching raises real throughput without a higher rate limit, because tokens read from the cache don't count toward the default input tokens per minute (ITPM) limit. The content worth caching is whatever repeats: system instructions and prompts, large context documents, tool definitions, and conversation history. For this agent, the tool definitions and instructions come first, and the removed tools can return.

To see whether it is working, the team watches the cache hit rate on the Usage page in the Claude Console (`platform.claude.com/spending/api-usage`) and tunes the caching strategy from there.